**Q: How should I lay out ownership and accounts so that the openshell-policy services can't tamper with who is trusted to sign?**

The openshell-policy quickstart in anthropics/claude-quickstarts calls this protecting the trust root. Have the policy owner own `policy/`, `agentpolicy.yaml` and the directories above them. Run the services as an account of its own that can write only `state/`. Then set:

```yaml
protect_signers: true
```

With that set, the services refuse to run if their account could edit or replace `signers.yaml`, the file that holds the entries for signing keys. Some `agentpolicy` commands are meant for a person who can write `policy/`: `promote` and `shrink` with `--apply`, `check`, and `ceiling`.